Links in a project moved from standalone Claude Design (claude.ai/design) to Claude are clicked right on the page, since there is no Play mode. They pause while Properties or comments are open. Two kinds don't open at all: links to files that aren't pages, such as Excel or PDF files, and some links that jump to a spot on the same page.